Priya has been asked to put live video into a Windows desktop tool that her company's field engineers use. She would rather read working C++ than begin with an empty project, and she wants to know where Zoom keeps its official examples.

The Zoom plugin for Claude, found in the `partner-built` folder of Anthropic's `knowledge-work-plugins` repository, has a Video SDK skill for Windows. That skill includes a reference guide to Zoom's official Video SDK Windows sample applications, at `skills/video-sdk/windows/references/samples.md`. The guide gives the official repository for the samples as https://github.com/zoom/videosdk-windows-rawdata-sample.

In the guide, Priya finds a table of twenty samples, each with a description and key features, from VSDK_SkeletonDemo (a minimal session join) to VSDK_DuilibDemo2 (a complete GUI application). A recommended learning path follows the table.